# A conversation about keys and quota for an Activity Feed poller

Priya was setting up a scheduled job against the Activity Feed of Claude Platform's Compliance API, and Marcus was pairing with her.

**Priya:** We already have a Claude API key. Can the poller reuse it?

**Marcus:** No. The Compliance API accepts a Compliance Access Key or an Admin API key. A Claude API key fails authentication there.

**Priya:** I ran a few dozen tests with it this morning. Did those eat into our rate limit?

**Marcus:** They cost nothing. Authentication failures are turned away before the rate limiter sees them. That covers a Claude API key, a key the service doesn't recognize, and a request with no key at all.

**Priya:** So a misconfigured key is harmless to the budget.

**Marcus:** Only that kind of misconfiguration. Suppose the key is valid but lacks the scope that the endpoint requires. You get a 403, and one unit of quota is spent before it comes back. The Security posture endpoint is the one exception, because it checks scope ahead of the rate limit, which makes its scope 403 free.

**Priya:** And once the key is right, the job has 600 requests per minute?

**Marcus:** The parent organization has 600 per minute. Your job gets what the others leave. Add up every key, every linked organization, and every concurrent worker, and keep the total below that shared limit.

**Priya:** I can't see what the other teams are sending.

**Marcus:** You can see the effect. Read `anthropic-ratelimit-requests-remaining` on your responses and slow the poller as the number falls, so that it backs off before a 429 arrives.